Two things were improving at once, according to one healthcare technology executive: core AI models and agentic tooling, meaning the layer that sits above the models. He connected this to an accelerating run of surprises about what AI could do, arriving more quickly over the previous five or six years. The observation came from Epic's SVP of R&D, Seth Hain, in conversation with Anthropic's Jonathan Dahlberg at "The Briefing: Enterprise Agents".